The What If the Tactician Built This plugin, made by Lex from SigmaStudioz for the Claude marketplace, contains a single skill. That skill is named `what-if-the-tactician-built-this`. Its description says to use it for negotiation strategy under two conditions together: there is a counterparty, meaning the other side of the negotiation, who is able to respond, and there is a deadline that constrains the next move.